**Anthropic C# SDK 12.18.0 and 12.19.0: authentication options**

Version 12.18.0 of the Anthropic C# SDK, released on 2026-05-05, added three authentication features to the client: Workload Identity Federation, interactive OAuth, and auth profiles. It also added support for setting headers via env, meaning through the environment. Version 12.19.0, published on the same date, allowed the client to target a workspace for OIDC (OpenID Connect) federation token exchange.